Until an admin switches it on, signing in to an organization from Claude Code or from the Claude for Microsoft 365 add-in is not possible, because that sign-in is off by default. Admins enable it for Claude Code and for the add-ins for Excel, PowerPoint, Word, and Outlook in the console where they already manage Claude Desktop, the Enterprise Admin Console. Anthropic announced this in beta on November 20, 2026.